**Go tools fail TLS checks in the macOS sandbox with no MITM proxy**

When `terraform`, `gcloud`, `gh`, or another Go-based tool can't verify TLS certificates inside the Claude Code sandbox on macOS, the fix depends on whether a MITM (man-in-the-middle) proxy is in use. Without one, don't turn on `sandbox.enableWeakerNetworkIsolation`, which lowers security by exposing a potential data exfiltration path through the system trust service. Have the affected tools run outside the sandbox by adding them to the `excludedCommands` setting.